**Two engineers report "web identity" failures on Claude Platform on AWS, with different error messages. How do I tell whether to fix the account or the role?**

Read the error, because there are two separate causes.

A federation error on every request points to the account. Outbound web identity federation has to be enabled once for each AWS account that hasn't used Claude Platform on AWS. Amazon Bedrock doesn't require this step, so earlier Bedrock use doesn't mean it was done.

A 403 `permission_error` that names a denied STS action points to the calling principal. It lacks `sts:GetWebIdentityToken` or `sts:TagGetWebIdentityToken`, and the message tells you which action was denied. This happens even when the principal's `aws-external-anthropic` actions are granted, so add the missing STS permission to its IAM policy.